**Finishing Claude Code tasks sooner with a larger model**

A developer who wants to finish work quickly in Claude Code might reach for a smaller model such as Sonnet. The Claude Code team at Anthropic reasons differently: less steering plus better tool use adds up to faster overall results, even when the model itself is larger and slower. By that arithmetic the bigger model almost always wins on total time, which is why the team advises using Opus with thinking for all tasks.